A smart-greenhouse assistant has tools that open vents and start irrigation pumps. Its builder hesitates to let anything replay old conversations: she pictures flooded seedlings and a surprise invoice.

She wants to run `/claude-api preserved-thinking-migration`, the subcommand of Claude Code's `claude-api` skill that finds code edits invalidating `thinking` blocks (under preserved thinking, a block holds only while the `system` prompt, `tools`, and earlier messages are unchanged). The pumps stay off, because every replay sets `tool_choice` to `none`, which means no tool runs. Each replay also asks for just a few output tokens.

There is still a charge. Both the test requests and the replays are real Messages API requests, billed at the model's normal rates. The skill tells her the cost up front and sends nothing until she approves.